Thirty days of daily rows are being added up by hand in a spreadsheet at a grant-writing service, just to get one monthly token total for each Claude model it uses.

The Usage and Cost Analytics API can do that collapsing. On the usage endpoint, grouping by `model` and omitting `time_bucket_width` returns one row per model for the whole range:

```
GET /v1/organizations/analytics/usage
  ?group_by[]=model
  &starting_at=<UTC midnight>
  &ending_at=<UTC midnight>
  &limit=1000
```

When the service later wants other cuts, further grouping dimensions include `api_key_id`, `workspace_id`, `service_tier` and `context_window`. One exception applies: a Claude Enterprise organization can't split by API key, workspace or service tier, so those three groupings are unavailable there. The query needs an organization credential for this API, which individual accounts don't have.